**Q: So my agent's shipped, and my v1/v2 plan is pretty long. Will `/wrap-up` walk me through all of it, or how does it pick what to suggest?**

It picks only one or two items. For "Here's what's next", the `wrap-up` skill in anthropics/launch-your-agent has Claude choose 1–2 extensions from the v1/v2 plan that matter most for your use case, pitched concretely: what each does for you, what it takes, and how small the change is. The rest of the plan stays written down.

Alongside whatever the plan holds, the skill lists standard candidates for a Claude Managed Agent: delivery via a connector (Slack or email, gated with `always_ask`), a memory store if runs repeat themselves, wiring a mocked connector for real, and a generated interface.